Posts on a parenting forum often fall into gray areas, such as a question about a child's fever or a vent about a custody dispute. The developer's Claude API moderation prompt lists the unsafe categories by name only, and several rounds of rewording have not made the verdicts accurate enough.

For complex scenarios like this, there is an advanced step beyond standard prompt engineering: keep the category list, and also give Claude a definition and related phrases for each category. The prompt then says what each label covers. One entry from Anthropic's Python example shows the form:

```python
unsafe_category_definitions = {
    "Self-Harm": "Content that enables, encourages, or excuses acts of intentional self-harm.",
}
```

The forum's developer writes an entry like this for every category, adds phrases related to each topic, and puts both the names and their definitions in the moderation prompt next to the post being checked.